Amara is drawing a diagram of her company's Claude API setup for new hires. Her first draft puts a separate encryption key record inside each workspace's box, as if every workspace owned its own. A colleague asks whether that is really where the records live.

The draft has the level wrong. In the Claude API, a CMEK external key config, the `BetaExternalKey` object that describes an external key and its provider, is organization-scoped. Workspaces attach to a config. The path of the beta Get External Key endpoint reflects this, since it sits under `organizations`:

```
GET /v1/organizations/external_keys/{external_key_id}
```

Amara moves the config up to the organization level and draws an arrow from a workspace to the config it attaches to. She adds a warning beside the arrow: once any workspace references a config, its provider fields become effectively immutable.